**Q: New to this. What's wrong with writing "Σ 1/n ≤ ζ(1)", and how does the math-olympiad plugin's verifier catch that kind of step?**

ζ(1) is a pole, and the analytic continuation of a sum is not the sum. That claim is the example for Pattern 6, "Divergent sum behind analytic continuation", in verifier_patterns.md from the math-olympiad plugin in Anthropic's claude-plugins-official repository.

The pattern applies when a divergent-looking sum is said to be "bounded by ζ(s)" or something similar. The verifier mentally substitutes the boundary value of the claimed parameter range into the bounding expression. A pole or ∞ at that point means the original sum diverges, regardless of what the continued function says elsewhere.